Dmitri runs operations at a small architecture studio. Colleagues have asked him whether they can prepay for extra Claude use at a lower price. Some of them have personal subscriptions, and the studio itself pays for a Team plan, so he wants to know who qualifies.

What they are describing is a Claude usage bundle, a discounted pre-purchase of usage credits, which cover use beyond a plan's included limits. Usage bundles are available on four plans: Pro, Max, Ultra and Team.

Colleagues with an individual Pro, Max or Ultra subscription can buy bundles as subscribers. On the studio's Team plan, Owners and Primary Owners can purchase them. Whichever of these plans applies, usage credits have to be enabled before a bundle can be bought in Settings > Usage.